For years of product-tagging jobs, a craft-supply shop has kept a shared settings object that dials down randomness on each call. After its client begins sending Claude API version `2026-10-21`, all tagging requests fail with HTTP 400. The developer switches models twice and tries gentler values, with no change.

On version `2026-10-21`, a request that includes any `temperature`, `top_p` or `top_k` parameter returns a 400 error on every model. The value is irrelevant and so is the model, which is why neither experiment helped. A `temperature` inside the 0.0 to 1.0 range that version `2023-06-01` required is rejected as well. The fix is to delete all three parameters from the shared settings so that they are absent from the request. A 400 `invalid_request_error` is not retryable, so the failed tagging jobs should be resubmitted only after that edit.